An IT administrator, Beatriz, gets a puzzled message: two developers opened fresh Claude Code sessions, and one is asked for approval far less often than the other. Neither remembers changing a setting.

The version and plan are worth checking, because they determine whether a session starts in auto mode. Auto mode is a Claude Code permission mode in which a classifier model reviews actions instead of the user, so most actions run without a prompt.

- In Claude Code v2.1.283 or later, auto mode is the built-in starting permission mode for interactive terminal and VS Code sessions.
- In earlier versions, auto mode is the built-in starting permission mode only on Pro, Max, Ultra and Team plans.

A developer on an earlier version and a plan outside that list does not get auto mode as the built-in starting mode.